Members of a writing community submit links to their stories, and Claude gives feedback. During testing, a link to an unusual file came back from the web fetch tool with the code below, so the developer dropped the app's file type check and let this error act as the gatekeeper.

```json
{
  "type": "web_fetch_tool_result_error",
  "error_code": "unsupported_content_type"
}
```

That shortcut is fragile. On the Claude API, `unsupported_content_type` says only that the tool does not support the content type it met. Text, HTML and PDF are supported, and the set can expand without notice, so a type rejected today might be accepted later. A fetch can also return content outside those three types, such as a ZIP file.

Treat the error as information to show the member, and do not depend on it to block other types. A rule such as "stories only" belongs in the application's own check.